**`served_version_id` as a rollback for a withheld plugin**

`served_version_id` is the Plugins API field that selects a plugin's served version, the one members get. If a content scan withholds a plugin that is organization-owned and in a `manual` marketplace, you can set this field to an earlier version whose scan does not withhold the plugin. Members then have the plugin back while you prepare a fix. After the fixed version's scan reads `pass` or `warn`, set `served_version_id` again, this time to the fixed version. The rollback pins the plugin permanently.